**Q: I've deployed my Auto mode rules for Claude Desktop on 3P, but I'd like proof they work without trying anything dangerous. Is there a safe test?**

Yes. Block a harmless shell command and see whether the Auto mode safety classifier enforces the rule.

1. On one device, add a `hard_deny` rule to `autoModeRules`, such as `"Never run the logger command"`.
2. Quit and reopen Claude Desktop.
3. Start a session in Auto mode.
4. Ask Claude to run that command, and check that the classifier blocks it.

```json
{
  "autoModeRules": {
    "hard_deny": [
      "$defaults",
      "Never run the logger command"
    ]
  }
}
```

Keep `"$defaults"` first, because a `hard_deny` list without it can replace the built-in rules.